The Hostinger Connector plugin gives Claude, working in Claude Code, the ability to manage several Hostinger account resources besides websites. These include mailboxes, online stores, email marketing contacts, subscriptions and orders. They correspond to service areas named in the plugin's marketplace listing, such as Email, Ecommerce, Email Marketing and Subscriptions & Payments.